To see reposts, quotes, replies, likes and post views on Threads, or to track follower changes, shares, comments, likes and views on TikTok, a user can ask Claude for a report. The same goes for follower growth, shares, comments, impressions and reactions or likes on Facebook Pages and LinkedIn Pages. The connector that supplies these reports is Windsor.ai for Social Media.